**Reading one Claude Tag API error body, field by field**

The JSON below came back from a Set Up Slack Channel request in the Claude Tag API, a beta for Claude Enterprise organizations that needs the header `anthropic-beta: experimental-claude-tag-2026-10-21`.

```json
{
  "type": "error",
  "error": {
    "type": "invalid_request_error",
    "message": "settings.model: must be a model the organization is offered",
    "details": {
      "error_code": "slack_channel_set_up_settings_refused",
      "slack_channel_id": "slch_011CZkZmRt4vNq8sHbYw2KdX"
    }
  },
  "request_id": "req_018EeWyXxfu5pfWkrYcMdjWG"
}
```

**`error.message`** follows the pattern `settings.{setting}: {reason}`. Here the setting is `model`, and the reason is that the organization isn't offered that model.

**`error.details.error_code`** identifies the cause. `slack_channel_set_up_settings_refused` arrives with status `400` and says that the API rejected one of the settings you sent.

**`error.details.slack_channel_id`** is present because setup happens in two stages. The API first sets the channel up, and afterward it applies the settings. A channel setup error tells you that the first stage worked and the second didn't, so a new channel exists under this ID. For this code, the channel remains set up and has nothing stored.

You have two ways forward once the `model` value is corrected: change the settings of channel `slch_011CZkZmRt4vNq8sHbYw2KdX`, or repeat the setup request.

If you repeat it, expect different behavior. A setup request aimed at a channel that is already set up acts as an update, and any failure comes back as an update's error. When such a request is refused, the channel holds on to whatever it had stored. The one exception concerns the reply mode after a `409`.